An airline catering company needs a change plan for swapping out the early link between Claude and its meal-order database. The project manager asks the developer for the steps in sequence so that nobody loses access halfway through.

The link is an MCP tunnel in Claude Enterprise whose page shows "This is a beta tunnel", which means replacement rather than an in-place upgrade. The sequence is:

1. Set up a new tunnel next to the old install.
2. Add the new connectors.
3. Move members to the new connectors.
4. Remove the old connectors.
5. Stop the old install.
6. Archive the old tunnel, which is permanent.
7. Delete the old credentials.

The old connectors stay in place until step 4, and the old tunnel has to keep working until it's replaced, so teardown comes only after members have reconnected.